`schedule.last_run_at` on a Claude Managed Agents deployment (beta API) records when the most recent scheduled run actually started. A deployment is an agent configured to run autonomously, optionally on a cron schedule. The field stays null until a scheduled run completes. Manual runs leave it untouched, and archiving the deployment preserves it.

```json
"schedule": {
  "expression": "0 9 * * 1-5",
  "timezone": "America/Los_Angeles",
  "type": "cron",
  "last_run_at": "2026-03-16T16:00:09Z"
}
```